**Evidence for a skeptical team lead**

Hannah wants to add a crop-and-magnify step to her company's dashboard assistant. Her lead asks whether it changes any answers or only adds cost.

The Claude Cookbook zoom-tool recipe recorded a direct comparison. Its demonstration chart has two lines, Widget-A and Widget-E, about 8 pixels apart at month 48, next to a real crossing. Asked which was higher, claude-fable-5 without the tool confidently picked the wrong line in 36 of 40 recorded runs. Given the zoom tool, which returns a magnified crop of any region that the model requests, it zoomed in repeatedly, each crop tighter than the last, and was right in 40 of 40.

Hannah should present the condition along with the numbers. This near-tie contrast was tuned for claude-fable-5, and smaller models missed it much more often even with the tool. Each zoom also adds latency and tokens.